`bedrock-invoke` is the gateway format for Amazon Bedrock's InvokeModel requests on a self-hosted Claude Managed Agents server, used with `inference.provider` set to `gateway`. Its `inference.gateway.url` is the model route of the gateway that you run. That URL must be `https://` and must end in `/invoke`, with `{model}` marking where the model ID goes.

```yaml
inference:
  provider: gateway
  gateway:
    url: "https://llm-gateway.example.com/v1/model/{model}/invoke"
    format: bedrock-invoke
    model_map:
      claude-opus-5-6: "us.anthropic.claude-opus-5-6"
      claude-sonnet-5: "us.anthropic.claude-sonnet-5"
```